`trigger.category` gives the refusal category of a declined attempt in server-side fallback, the beta Claude API feature that retries a refused request on another model. The field is on the `fallback` block that follows the declined attempt. It matters for cost because `usage.iterations` lists a declined attempt's tokens whether or not they are billed, and a refusal before any output is charged only in the billed categories.